**Duplicate plugin marketplaces in a permission policy**

A permission policy's **Plugin marketplaces** list in the Enterprise Admin Console for Claude Desktop 3P takes precedence when a marketplace also appears in the organization-wide list: the group gets that marketplace with the policy's settings. Keep a copy in the policy only if the group needs different settings for it. If the organization-wide marketplaces were copied into a policy and the group should get all of them, update the policy once. Select **Also include the organization’s marketplaces**, remove the copies from the policy's list, and click **Save changes**.